**One fallback attempt, two requests counted**

Rate limit usage on a fallback model can run higher than the number of fallback attempts suggests. Under Claude API server-side fallback, an attempt may be turned away at fast speed (fast mode) and go ahead at standard speed. Such an attempt uses up two requests, not one, and the limit that it draws on is the requests-per-minute limit of that same model.